# Code walk-through: a Python cost helper for chart descriptions on Claude Sonnet 5.6

A reporting tool sends chart images to Claude Sonnet 5.6 and stores the written descriptions. The task suits the model's input and output types: text and images go in, and only text comes out. This plain Python helper estimates spend from token counts, with rates in dollars per million tokens (MTok).

```python
INPUT, OUTPUT = 2.00, 10.00
CACHE_WRITE = {"5m": 2.50, "1h": 4.00}
CACHE_READ = 0.10

def base_cost(mtok_in, mtok_out, batch=False):
    cost = mtok_in * INPUT + mtok_out * OUTPUT
    return cost * 0.5 if batch else cost

def cache_cost(mtok_written, mtok_read, lifetime="5m"):
    return mtok_written * CACHE_WRITE[lifetime] + mtok_read * CACHE_READ

print(base_cost(12, 3))              # 54.0
print(base_cost(12, 3, batch=True))  # 27.0
print(cache_cost(2, 50, "1h"))       # 13.0
```

**The batch flag.** Requests sent through the Batch API get 50% off input and output alike, so one multiplier covers both terms.

**The write rates.** Storing a prompt in the prompt cache is priced above ordinary input. On Claude Sonnet 5.6 the 5-minute cache costs $2.50 / MTok and the 1-hour cache costs $4 / MTok, compared with $2 / MTok uncached.

**The read rate.** `CACHE_READ` holds the Claude Sonnet 5.6 price, which is 5% of its base input. Anyone extending the helper to other models needs a per-model percentage:

- 5% for Claude Sonnet 5.6, Sonnet 5.5, Opus 5.6, and Opus 5.5
- 2.5% for Claude Fable 5.2, Fable 5.1, Mythos 5.2, and Mythos 5.1
- 10% for the remaining models

Every constant at the top of the file is a Claude Sonnet 5.6 price and has to be replaced if the tool changes models.